**Q: I'm benchmarking Claude Sonnet 5.5 against Claude Opus 5.5 with identical request bodies apart from the model name. Is that apples to apples?**

Not on effort, if your requests leave it unset. Effort is one of the Claude Platform levers that trade cost for intelligence, and its default varies by model. Claude Opus 5.5 defaults to `medium`, while Claude Sonnet 5.5 defaults to `high`. Your test would compare Claude Opus 5.5 at `medium` with Claude Sonnet 5.5 at `high`.

Set the level explicitly and record it with each result. Anthropic's cache duration measurement reported effort this way: Claude Opus 5.5 ran at both `medium` and `high`, and Claude Sonnet 5.5 ran at its default, `high`.